**Q: I'm new to in-house work and keep getting blog posts to approve at the last minute. How does Anthropic let its marketers check their own copy before it reaches a lawyer?**

Anthropic's legal team built the Marketing Material Self-Review Tool, a self-service tool pinned in Slack. As described in December 2025, go-to-market employees paste in their content and Claude analyzes it using a skill, meaning a file that holds the legal team's historical guidance and review framework. The tool identifies issues such as publicity rights concerns, overstated claims and statistical accuracy problems, and it flags them as low, medium or high risk. It suggests fixes before the marketer submits a ticket to the legal queue, where Legal does a final pass.